JSON output and visual input each appear in two of Anthropic's model-specific prompting guides. Claude Sonnet 5.5 has both: JSON output on reasoning tasks and complex visual inputs, listed as differences from Claude Sonnet 5. Claude Haiku 5.5 has JSON output with your own tools, a difference from Claude Haiku 4.5. Claude Opus 5.5 has tools for complex visual inputs, a difference from Claude Opus 5.